**A tool call in flight while an MCP tunnel is redeployed**

Picture a call that is still open when an operator applies a change to a Claude Enterprise MCP tunnel. The call gets a window of up to 60 seconds in which to end. A request arriving later is not taken by the component that is shutting down. Both behaviors belong to the stopping tunnel client, which accepts nothing new while it waits for its open calls. For Helm installs, the Helm upgrade options cover giving open calls more time.